**`uplifting-biomolecular-modeling` kits used by Binder Gauntlet**

Anthropic's `uplifting-biomolecular-modeling` release of accelerated builds has several kits relevant to the Binder Gauntlet binder-design skill. Generators: RFdiffusion, RFdiffusion3, BindCraft (the `colabdesign` kit), PXDesign, BoltzGen, Proteina-Complexa, Genie 3, mosaic and the ESM cookbook's gradient-guided binder design through ESMFold2. Sequence design: ProteinMPNN with its soluble weights. Structure prediction: ColabFold, Boltz-2, Chai-1, Protenix, OpenFold3 and ESMFold2, including its fast, alignment-conditioned and no-alignment variants. Interface scoring: AF2 initial guess. RFD4-Proteina has no kit; it is installed from `RosettaCommons/RFD4-Proteina`, and its model card is at `huggingface.co/nvidia/RFD4-Proteina`.